Research is an item in the + menu of the Claude tab in Claude Desktop, with which Claude writes a report with sources. Version 20.24353.0 (2027-01-05) added it for third-party (3P) deployments, in places where web search or a remote connector is available. A single report can take dozens of model requests, and those requests count toward the organization's token limit.